Someone new to Claude Managed Agents can react to a drafted agent config instead of answering a long list of questions. The onboarding interview lets the user describe the task in full, presents the agent as a proposal with suggestions inline, asks at most one batched follow-up for true gaps, then covers the environment and a live test session. The command that starts this interview is:

```
/claude-api managed-agents-onboard
```